**Q: The egress gateway listener in self-hosted Claude Managed Agents already checks a key, so network restrictions on it are overkill, right?**

Restrict it anyway. The egress gateway is an optional proxy between your sandboxes and the internet, and the server listens for it on a separate port. That listener is off by default. Once it's on, its default address is port 8410 on every interface, and it asks for the gateway's key. It also speaks plain HTTP, and its answers carry stored credential values, so only the gateway should be able to reach it.

The Compose stack and the server Helm chart already let only the gateway through. If you run the server any other way, set up that restriction yourself.